The `budget-impact` slash command, part of the chief of staff agent in the Claude Agent SDK recipes of anthropics/claude-cookbooks, has Claude hand the analysis to a subagent called financial-analyst. Its first instruction reads:

```
Use the financial-analyst subagent to analyze the budget impact of: $ARGUMENTS
```

Here `$ARGUMENTS` is a placeholder that stands for the decision whose financial effect is to be analyzed.